**claude.ai refused to disconnect a workspace because Claude Tag is in read-only mode. Fine, I'll do it through the API. Which call do I use?**

The Claude Tag API (beta, Claude Enterprise organizations only) has no way to do it. Some changes that read-only mode refuses aren't available through the API either, whether the mode is on or off. Examples include:

* Making a refused setting change on the Slack defaults (Claude Tag's **Slack** page in claude.ai)
* Disconnecting a Slack workspace or Enterprise Grid
* Attaching a Bundle to a group direct message

To make one of these changes, an organization owner must turn read-only mode off first. For your case, have an owner switch the mode off, and then disconnect the workspace in claude.ai.